**Skipping the hand-written tool loop for browser or desktop control**

Having Claude drive a browser or desktop involves a tool loop, and you may also want approvals plus URL and file policies for the browser. Since October 7, 2026, the Claude SDK can run all of that, leaving you to supply the automation itself as one method per tool in a subclass. The classes to extend are the beta classes for the computer use tool and the browser use tool, added in TypeScript SDK 0.132.0 and Python SDK 1.12.0.